**Grant reports, donor appeals and meeting notes: routine work for Claude**

A nonprofit staff member writing a grant proposal or report, a donor appeal or acknowledgement, a newsletter, a board memo or a job posting can draft and edit it in the organization's Claude account (Team or Enterprise). The same goes for summarizing and analyzing meeting notes, survey results, and research and policy scans. Output bound for outside readers needs human review first, and unneeded names and identifiers are omitted. Claude Academy's example nonprofit AI use policy files all of these tasks under "Encouraged."